A training coordinator at a hotel group is preparing a slide for new supervisors. She remembers hearing about a four-part model for working with AI in which every word begins with the same letter, but she can recall only two of the words and doesn't want to invent the rest.

She is thinking of the 4D framework of AI Fluency, taught at Anthropic's Claude Academy. Its four parts are Delegation, Description, Discernment, and Diligence, and those are the words for her slide. The framework comes from the free course "AI Fluency: Framework and foundations" at academy.claude.com, which uses it to teach collaborating with AI effectively, efficiently, ethically, and safely. She can take the course before presenting, and point the supervisors to it afterward.